# Recipe: a nightly long-report job with the Anthropic Rust SDK

A scheduled job asks Claude for a long written report and saves the text. Nobody watches the output as it is produced, yet the job should still stream.

**Why stream.** The job allows up to 64,000 output tokens. The Anthropic Rust SDK (beta) returns an error for replies with a large `max_tokens` value unless they are streamed.

```rust
let client = ClientBuilder::from_env().max_retries(5).build()?;

let params = MessageCreateParams::builder()
    .model(Model::ClaudeOpus5_6)
    .max_tokens(64_000)
    .messages([MessageParam::user("Write a detailed report on the history of lighthouses.")])
    .build();
let stream = client.messages().create_stream(params).accumulate().await?;
let message = stream.final_message().await?;
println!("{}", message.text());
```

**Reading the code.** `create_stream()` delivers events as they arrive. Chaining `accumulate()` ahead of `.await` makes the SDK assemble the message from them too. Since the job wants only the result, it has no event loop and goes directly to `final_message()`.

**Retries.** Left at its default, the client retries up to two times, for three attempts altogether. The retried failures are:

- connection errors and timeouts
- 408 Request Timeout
- 409 Conflict
- 429 Too Many Requests
- 5xx server errors

This job calls `max_retries(5)` on the builder, which sets the default for every request the client sends. Passing `0` there disables retries, and the same method can be chained on one call, as in `client.messages().create(params).max_retries(5).await?`.

**One exception.** If the job later submits work with `client.messages().batches().create()`, fewer failures are retried. To avoid duplicate resources, the SDK repeats some create methods like that one only after a 429 or a failure to connect.